**Platform Differences in Distributed Slash Commands**

The plugin-dev plugin in the GitHub repository anthropics/claude-plugins-official includes a command-development skill, and one of that skill's reference files, `marketplace-considerations.md`, covers Claude Code slash commands that are distributed through marketplaces. Its starting point is that such commands need more consideration than commands written for personal use. They must work across environments, handle diverse use cases and provide an excellent experience for users whom the author does not know.

Working across environments begins with finding out which platform the command is running on. The reference's example command declares `allowed-tools: Bash(*)` in its frontmatter and matches the output of `uname` against known patterns:

```
case "$(uname)" in
  Darwin*)  PLATFORM="macOS" ;;
  Linux*)   PLATFORM="Linux" ;;
  MINGW*|MSYS*|CYGWIN*) PLATFORM="Windows" ;;
  *)        PLATFORM="Unknown" ;;
esac
```

Once `PLATFORM` is set, the example adjusts two values. On Windows it sets `PATH_SEP="\\"` and `NULL_DEVICE="NUL"`. In every other case it applies Unix-like handling, with `PATH_SEP="/"` and `NULL_DEVICE="/dev/null"`.

A second rule is to avoid commands that exist on one platform only. The reference marks !`pbcopy < file.txt` as bad because it is macOS-specific. The pattern it marks as good tests for each clipboard tool with `command -v` and uses the first one it finds:

```
if command -v pbcopy > /dev/null; then
  pbcopy < file.txt
elif command -v xclip > /dev/null; then
  xclip -selection clipboard < file.txt
elif command -v clip.exe > /dev/null; then
  cat file.txt | clip.exe
else
  echo "Clipboard not available on this platform"
fi
```